To keep a sandboxed process apart from the user who launched it on Windows, Anthropic Sandbox Runtime (srt) combines three native mechanisms. Explicit access control entries (ACEs) grant or deny access to the filesystem paths in the configuration, the process runs with a write-restricted token, and outbound connections meet an egress fence built on the Windows Filtering Platform (WFP). Windows support is still alpha. The fence keys on the security identifier (SID) of a separate local account that the process runs under, named `srt-sandbox`.